The bar-prep-questions skill in Anthropic's claude-for-legal law-student plugin describes itself as supplemental drilling. It says that it does not replace a bar prep course, since commercial prep courses have the full curriculum. It also declines to predict the bar exam, adding: "Nobody can. Study everything."